**Questions and answers: prompt caching and message threads on the Claude API**

*Our application already uses prompt caching. What would a message thread add?*

The two remove different work. A cache read spares the model from reprocessing the start of the prompt, but each request still uploads the entire conversation, and the Claude API handles all of it before the model begins. A message thread, set through the `thread` request field, lets every call after the conversation's first send only its new messages. The result is a lower time to first token (TTFT), the wait before output starts, as the client experiences it.

*Can we turn caching off once threads are on?*

No. A thread stores nothing in the cache, and the model goes on reading the complete conversation. Treat the thread as an addition to caching, and measure it that way.

*Which applications gain from it?*

Those that make many calls over a single history that only grows at the end. Two more conditions apply. The time between calls, counting tool execution and the user's pauses, has to be shorter than the thread's lifetime. There also has to be something heavy to stop sending or waiting on: a long accumulated prompt, large payloads or a slow uplink.

*Which ones gain nothing?*

A task finished in one call, a wait that is measured on a task's first call, and code that rebuilds the history all stay as slow as before. With short prompts, expect a difference too small to detect.

*Our agent makes dozens of calls. Is a thread the main fix?*

Not necessarily. In a multi-turn agent the call count is often the largest part of the wait, since every call incurs its own TTFT. A thread shortens that wait on the later calls. Making fewer calls, and letting calls overlap, is a separate line of work.